“Already linked somewhere else” appears in two messages from Claude Platform's Verification Portal, and they differ on retries. For “This account is already linked somewhere else”, trying again achieves nothing, as an account can be linked in just one place at a time. See whether another of your organizations has the link, and ask your account team or Anthropic support to move it. For Azure's “Claude usage in this subscription is already linked somewhere else”, link once more, then contact your account team if it recurs. Skip that retry if your own customers use Claude through your product.